**GitHub issue #50384 for Claude Code**

Issue #50384 in the anthropics/claude-code repository is where the status of Claude Code's `Illegal instruction` error is tracked. That error appears when the native binary uses CPU instructions that the processor doesn't support, and it has no native-binary workaround. A report should state the CPU model. On Linux, get it with:

```bash
grep -m1 "model name" /proc/cpuinfo
```

On macOS, use:

```bash
sysctl -n machdep.cpu.brand_string
```